A senior associate receives a model that splits a consumer brand's sales into four broad buckets and asks whether that is detailed enough. Under the initiating-coverage skill, in the equity-research plugin of Anthropic's financial-services repository, it is too coarse. Task 2 (Financial Modeling) states that the revenue-by-product table "Must have granular sub-categories (not just 3-5 top-level categories)."

The other key requirements give her a checklist. Each category shows absolute revenue in $M, its % of total revenue, and its YoY (year-over-year) growth %. The table shows mix shift over time, meaning how the shares of revenue move between categories across the years. All projections link to the Assumptions tab. An earlier note in the same workflow says that assumptions are documented in each tab as blue text inputs, not in a separate tab, so she may find them there.